**Pull request description: stamp each build so failed uploads can be recognized**

*Service:* nightly and hotfix jobs that upload to the Claude Plugins API with Create a version.

**Problem**

After a `5xx` or a lost response, each job checks whether its upload was stored. It lists the plugin's versions, keeps those newer than the `latest_version_id` it recorded beforehand (or, with no recorded ID, those created since its first attempt), and continues with one that it owns.

Ownership was decided from `created_by` alone: a version counted as ours when that field was an `api_actor` with our `api_key_id`. That is the API's definition of ownership, but both jobs use the same key. Last week the nightly job lost a response, found the hotfix job's version in the list, and reported its own build as shipped.

**Change**

- Each build now sends its own `release_notes` value, containing the job name and commit hash.
- The recovery check requires both a matching `api_key_id` and `release_notes` equal to what this run uploaded. The second comparison is needed whenever several runs share a key.
- The `api_key_id` now lives in configuration. We read it from an earlier upload made with this key. A deployment where that ID is unknown also relies on the `release_notes` comparison.
- A version with `null` in `release_notes`, or one the job cannot identify for any other reason, is treated as not ours.

**Reviewer note**

Builds uploaded before this change share identical notes, so the check cannot tell them apart.